**Our platform team is reviewing the Agent SDK Kubernetes example from claude-cookbooks, and someone said a few of the containers run as root. Which ones, and was that deliberate?**

The supporting services do: the gateway, Redis and nginx all run as their stock images' default users, which are root. Anthropic's README lists hardened supporting services among the things the example does not provide and explains the priority: "The hardening budget went to the agent pods, which are the ones running model-driven code."

In this pod-per-session design, the gateway creates and routes to agent pods, Redis stores the session-to-pod mapping, and the egress proxy is configured through `nginx.conf`. The README advises locking these services down to your organization's baseline before production.